**The helper in `~/.claude/remote/` on Windows remote machines**

The helper in `~/.claude/remote/` is a program that Claude Desktop installs by default along with Claude Code on a remote machine for SSH sessions. On a Windows remote machine, it doesn't stop on its own. It is also not the only thing that may remain: programs that Claude Code started can keep running after a session ends, so check the machine for them at that point.